**Q: Migrating to Claude Opus 4.7 in a JetBrains IDE. What exactly can the Claude API skill change for me?**

JetBrains listed four things the Claude API skill can do in a migration to Claude Opus 4.7. It can update the model references in your code. It can move manual thinking settings over to adaptive thinking. Outdated parameters and beta headers can be cleaned up as well. Finally, the skill can suggest the right effort level inline. JetBrains offered this migration as its example of how developers on JetBrains IDEs and Junie can handle a Claude API upgrade as a guided IDE workflow.